**Fresh Debian install. What's the recommended way to get the Claude desktop app, and why does my terminal say `curl: command not found`?**

Install the Claude desktop app for Linux (beta) from Anthropic's apt repository. That way, new versions arrive through your system's regular package updates. Setting up the repository uses two tools: `curl` downloads Anthropic's signing key, and `gpg` verifies it. Fresh Debian and Ubuntu installations may not include them, which explains your error. If either `curl` or `gpg` reports `command not found`, one command installs both:

```bash
sudo apt install curl gnupg
```

Note that the package providing `gpg` is named `gnupg` in that command. With both tools in place, continue with the repository setup.